**The admin role in Claude Design**

Claude Design's admin role was added for larger teams in the beta update that Anthropic announced on June 17, 2026. The role has two stated powers. It can approve a single standard design system, and it can lock down edits. It arrived in the same release that made Claude Design keep to a user's design system across projects.